**How to check Bajaj Finance loans and card limits through Claude**

The Bajaj Finance connector lets Claude answer questions about a person's Bajaj Finance account. These steps follow its listing in the Claude marketplace.

1. **Add the connector.** The Bajaj Finance listing has an "Add to Claude" link, which opens in a new tab.
2. **Sign in.** Use the mobile number registered with Bajaj Finance. The listing describes this sign-in as secure.
3. **Ask about active loans.** Each one can be viewed with its status, its EMI amount and its outstanding dues, where an EMI (equated monthly instalment) is the regular loan payment. The listing's sample question on this subject is "When is my next EMI due?"
4. **Look at a Flexi loan.** The connector reports Flexi loan details, including available withdrawal limits.
5. **Check the EMI Network Card.** The card's limit, status and card details are all available. Here the listing suggests asking "How much limit is left on my EMI Card?"
6. **Ask about the company's offerings.** Beyond the personal account, the connector provides answers about Bajaj Finance products, charges and eligibility.

Two different limits appear in these steps. The available withdrawal limit in step 4 belongs to a Flexi loan, while the limit in step 5 belongs to the EMI Network Card.